A web marketer has signed contracts with several well-known customers and assumes that means their brand marks can appear on the homepage. He asks counsel, "Can we use customer logos on the site?"

According to the `is-this-a-problem` triage skill, part of the product-legal plugin in Anthropic's anthropics/claude-for-legal repository, this question is a trap: it seems fine but may have a twist. Logo use is a separate permission from the contract relationship, so being a customer does not settle it. The skill has Claude flag the request as potentially implicating publicity or endorsement rules and the customer's own contract terms.

Before answering, Claude asks the catch question: "What does the contract say about publicity? Do we have written permission?" If the reply suggests a real issue, the skill has Claude flag it for research and route it instead of reaching a legal conclusion from the question alone.